**The session `livestream` path in the Zoom Events API**

The `livestream` path of a session holds that session's livestream configuration in the Zoom Events API. Two methods are listed for it in the Events reference of the partner-built Zoom plugin for Claude: GET reads the configuration and PATCH updates it. The two operation IDs differ in capitalization, since the first begins with a lowercase letter and the second with an uppercase one.

```
GET   /zoom_events/events/{eventId}/sessions/{sessionId}/livestream  getSessionLivestreamConfiguration
PATCH /zoom_events/events/{eventId}/sessions/{sessionId}/livestream  UpdateSessionLivestreamConfiguration
```